A consultant maintains a reporting job for a bike-rental company. The job already reads agent figures from the older reports, and the client now wants queue history, detailed records and a history of agent statuses as well. She needs to know whether the existing permission is listed for those calls.

It is not. In the granular OAuth scopes reference of the Zoom plugin for Claude, the Zoom Contact Center Legacy Reports group gives `contact_center:read:agent_report:admin` to four endpoints, and the remaining three each have a scope (app permission string) of their own:

```
List historical detail reports        contact_center:read:engagement_report:admin
List agent's status history reports   contact_center:read:agent_status_report:admin
List historical queue reports         contact_center:read:queue_report:admin
```

The first pairing is hard to guess from the name, because the detail reports endpoint uses the resource `engagement_report`. She adds all three scopes to cover the request.